Some workflows in a Claude Enterprise organization run in large numbers while asking little of the model each time: a support team condensing tickets into summaries, for instance, or staff producing first drafts of emails. Because Enterprise pricing is partly usage-based, the model chosen for such jobs has a direct effect on spend. Admins who find high-volume, low-complexity work like this should test whether Claude Haiku suits it better, since moving these use cases to Haiku can bring consumption down significantly.